**Q: After I push, I sometimes get a suggestion to run a security scan. I like the Claude Security plugin fine, but I'd rather start scans myself. How do I make that tip go away?**

Set this:

```
CLAUDE_SECURITY_SCAN_TIP=off
```

That stops the Claude Security plugin for Claude Code from suggesting a scan after a push. It is a different setting from the telemetry switches. The plugin counts how often a scan is suggested after a push, and `DISABLE_TELEMETRY=1` keeps such counts from being sent to Anthropic, while `CLAUDE_SECURITY_SCAN_TIP=off` is the one that stops the suggestion itself.